**Does the SDK message type split alter what Claude receives?**

It does not: the fields and values in outgoing requests are identical to what earlier Anthropic SDK versions produced. The change is in how code names a message. Where one type covered user, assistant and system turns alike, the SDK releases for Claude API version `2026-10-21` define one per role, called `UserMessageParam`, `AssistantMessageParam` and `SystemMessageParam`, with `Beta`-prefixed versions on the beta side. Their unions are `MessageParam` and `BetaMessageParam`.